In a team chat tool, engineers supervise a database agent built on Claude Fable 5.2. When the agent pauses, whoever is watching usually reacts with a thumbs-up or types "go", and the integration forwards that as the next message.

Anthropic's guidance for Claude Fable 5.2 is to be more explicit than that. When asking the model to keep going, say exactly what you want done. A bare "continue", a "go" or a thumbs-up leaves the approved action unnamed. A better reply reads:

```text
Yes, run the migration on the staging database
```

That sentence names both the action and its target. The developer of the integration can apply the advice by asking engineers to type the action out, or by having an approval button send a full sentence describing the approved step to Claude Fable 5.2 in place of the emoji.